A prototyping tool for mobile game studios carries a long block of design coaching in its system prompt. The developer added it because generated store pages looked bland and interchangeable. He is upgrading to Claude Opus 4.8 and wants to know whether the whole block must come along.

Users call that generic look the "AI slop" aesthetic, and Claude Opus 4.8 needs less frontend design prompting than previous models to steer clear of it. For earlier models, Anthropic recommended a lengthier prompt snippet in its frontend-design skill. Claude Opus 4.8 produces distinctive, creative front ends from more minimal guidance, so he can try a short snippet that bans overused fonts, cliched color schemes and predictable layouts. For variety, that short guidance works well with a concrete design spec or with asking the model to propose options before building.